**Design note: a research agent with no tool execution in our code**

*Goal.* Build an agent on the Claude API that answers questions about recent events and runs calculations on what it finds. The team does not want to manage a sandbox.

*Decision 1: use server-side tools.* These run wholly on Anthropic infrastructure. Our part is to declare them in the `tools` parameter, after which Claude handles the rest.

*Decision 2: web search and web fetch for information.* Our questions concern news and recent docs that fall after Claude's training cutoff, and users sometimes point to a specific URL. Claude issues a query or a URL, and Anthropic executes it and returns results with citations.

*Decision 3: code execution for calculations.* This tool gives Claude an Anthropic-hosted container with file and bash sub-tools built in. It involves no client-side execution, which fits the goal.

*Decision 4: plan for programmatic tool calling (PTC).* With PTC, Claude writes a script that invokes tools as functions, which replaces a separate round trip through Claude for every call. The script runs in the code execution container. PTC is the better choice than standard tool use in two situations: when a task involves many sequential tool calls, and when intermediate results are large and should be filtered before they reach the context window. We will apply it to tasks that meet either condition and keep standard tool use for questions that need only a call or two.